`AsyncAnthropic(auth_token=environment_key)` supplies the client for a Python `EnvironmentWorker` serving self-hosted Claude Managed Agents sessions (beta). The worker below syncs memory stores at most once every 10 seconds and only logs deletions. Its key and ID come from `ANTHROPIC_ENVIRONMENT_KEY` and `ANTHROPIC_ENVIRONMENT_ID`, and `/workspace` must exist before it starts. `SIGINT` or `SIGTERM` cancels the asyncio task that runs it.

```python
import asyncio
import contextlib
import os
import signal
from anthropic import AsyncAnthropic
from anthropic.lib.environments import EnvironmentWorker


async def main() -> None:
    environment_key = os.environ["ANTHROPIC_ENVIRONMENT_KEY"]
    environment_id = os.environ["ANTHROPIC_ENVIRONMENT_ID"]
    async with AsyncAnthropic(auth_token=environment_key) as client:
        worker = EnvironmentWorker(
            client,
            environment_id=environment_id,
            environment_key=environment_key,
            workdir="/workspace",
            memory_sync_interval=10,  # seconds
            memory_sync_deletions="log_only",
        )
        task = asyncio.create_task(worker.run())
        loop = asyncio.get_running_loop()
        for signum in (signal.SIGINT, signal.SIGTERM):
            loop.add_signal_handler(signum, task.cancel)
        with contextlib.suppress(asyncio.CancelledError):
            await task


asyncio.run(main())
```